# Troubleshooting hookify rules by symptom

Hookify is the plugin in Anthropic's anthropics/claude-plugins-official repository that builds hooks from markdown rule files. A working rule sits at `.claude/hookify.{rule-name}.local.md`. Its YAML frontmatter carries `name` (a unique identifier), `enabled` (true or false), `event` and `pattern` (the regex to match), and Claude sees the message body underneath when the rule triggers. The hookify help sorts failures into three symptoms.

**Symptom 1: the hook does not trigger**

1. Check that the rule file is in the `.claude/` directory.
2. Verify that the frontmatter says `enabled: true`.
3. Confirm that the pattern is valid regex, and test it from the command line:

```bash
python3 -c "import re; print(re.search('your_pattern', 'test_text'))"
```

**Symptom 2: import errors**

1. Check that Python 3 is available:

```bash
python3 --version
```

2. Verify that the hookify plugin is installed correctly.

**Symptom 3: the pattern does not match**

1. Test the regex separately.
2. Check for escaping issues, and use unquoted patterns in YAML.
3. Start from a simpler pattern, then refine it.

For the third symptom it helps to recall that hookify uses Python regex syntax. In it, `\s` is whitespace, `\.` is a literal dot, `\d` is a digit, `|` means OR, `+` means one or more, `*` means zero or more, and `[abc]` is a character class. The help's sample patterns make good comparisons: `console\.log\(` matches "console.log(", `(eval|exec)\(` matches "eval(" or "exec(", `rm\s+-rf` matches "rm -rf", and `\.env$` matches files ending in .env.